**A one-person pilot with no git keys on the host**

Rowan, a platform engineer, wants to trial Claude Code cloud sessions on a spare VM before inviting the team. The runner should be tied to his account alone, and he'd rather not set up keys for the github.com repositories.

A self-hosted runner (public beta, Team and Enterprise plans) with the Anthropic git proxy fits, since Anthropic then serves git for the sessions. In a shell on the runner host he runs:

```bash
claude self-hosted-runner --environment-secret-file '/etc/claude/environment-secret' --base-dir '<writable-dir>' --lock-to-account '<your-email>' --use-anthropic-git-proxy
```

`--lock-to-account` locks the runner to his account, and `--use-anthropic-git-proxy` turns the proxy on. Because that last flag deletes and replaces the running user's global git config with no backup, Rowan uses a dedicated user or a container, never his own user. The proxy needs Claude Code v2.1.267 or later and Git 2.32 or later.